A client that refuses a tool call in Claude Managed Agents can also tell the model the reason. The `user.tool_confirmation` event's `result` is either `'allow'` or `'deny'`, and a denial may include explanatory text that the agent gets to see. A TypeScript client might send:

```ts
await client.beta.sessions.events.send(session.id, {
  events: [{
    type: 'user.tool_confirmation',
    tool_use_id: event.id,
    result: 'deny',
    deny_message: 'Run the tests before deploying.',
  }],
})
```

That optional explanation, used only alongside a denial, is `deny_message`.